Custom instructions are where a Claude Tag admin explains what the APIs behind an authorization server connection are for. The connection lets Claude call your APIs with an access token from your own OAuth 2.0 server, but Claude still needs to know what those APIs offer. After connecting, add a line like this to the scope's custom instructions:

```text
The internal orders API is at https://api.example.com; see GET /openapi.json for what it offers. Authentication is already set up.
```

The line names the host, points to a description of the API, and says that authentication is handled.